**Timeline: from an advisor's first remark to a chosen CRM**

This sequence follows the prospect-intake skill in Anthropic's Claude for Financial Advisors plugin in a session where tools for more than one CRM are available.

**The trigger.** The advisor may type "/prospect-intake", "clean up [prospect]'s statements" or "what to expect note for [prospect]". A remark made before any file exists works too, such as "[name] is interested in becoming a client" or "how should I proceed with [name]".

**Tool discovery.** Once the advisor chooses a search, Claude's own tools decide what is connected. A system qualifies when its tools are already listed or when a `ToolSearch` on the system's name returns them. Sessions that offer `ToolSearch` can hold tools back until loaded, so each unlisted system gets a search by name. Connector tool names use opaque prefixes, and the skill warns against guessing them.

**First CRM search.** Under the "Ask-Once, Then Route Convention", only one CRM is searched at this point.

**The question.** As soon as that search returns, Claude is to ask once which CRM is the book of record. The result does not change the timing, whether it is a match, several candidates, nothing or an error. The second CRM stays unsearched until the advisor answers, because a new prospect is often in neither.

**The offer to save.** The reply that takes the answer opens with a line for the advisor to paste into Settings → General → Instructions for Claude: "For new prospects, treat [CRM] as the book of record. Don't ask me to choose again." The pasting is the advisor's job. Claude can't write those settings and must not offer or claim to.

**Routing.** Later CRM searches and writes go only to the system the advisor named.